**Q: I gave my Claude Tag API key the write scope, figuring write implies read like it does in most systems I've used. Is that right? And if not, how do I see what I just changed?**

It isn't right for this API. In the Claude Tag API, a beta for Claude Enterprise organizations, `write:claude_tag` covers the `POST` and `DELETE` endpoints and grants no reads. Calling a `GET` endpoint takes `read:claude_tag` on your Enterprise Admin API key.

You can still see the outcome of a change with a write-only key, because the response to a change contains the changed resource regardless. Add `read:claude_tag` when your code also has to list or fetch resources through `GET` requests.